A developer at a travel agency wants an agent that drafts itineraries. His prototype keeps everything in one large settings file, mixing the prompt text with details of the machine the tools run on. Moving to a hosted service, he wants to know what he must hand over.

Claude Managed Agents asks for two configurations. The first is the agent config, which covers the tools, skills, model and system prompt. It is reusable and versioned. The second is the environment config, which defines the sandbox and is reusable across agents.

He therefore splits his file in two: the itinerary-writing instructions and tool choices go in the agent config, and the sandbox description goes in the environment config. Anthropic runs the agent loop. With both configurations in place, he starts a run, called a session, through `sessions.create()`.